Claude Managed Agents, Anthropic's pre-built agent harness for long-running and asynchronous work, has beta status. Its beta header value is `managed-agents-2026-04-01`. In raw HTTP requests to a Managed Agents endpoint, the value is sent in the `anthropic-beta` header:

```
anthropic-beta: managed-agents-2026-04-01
```

Individual features within Managed Agents may have their own header instructions, and those take precedence for the feature being called.